# Questions from members about the new Claude projects

*What does a new project do?*
You say what needs to be done in one conversation. Claude opens a thread for each piece, runs those threads in parallel, and comes back to you with what needs you. The feature is in public beta on Claude Team and Enterprise plans.

*How do I create one?*
An owner first turns on Project coordinator for the organization. After that, open Projects in the sidebar and select "New project." This works on the web, in Claude Desktop, and in Claude Mobile.

*Do I have to upgrade my classic projects?*
No. Upgrading a project from the classic (earlier) version is optional, and you do it for one project at a time.

*Can I undo an upgrade?*
The original is archived when you upgrade, and it can be restored. Work that you did in the new project doesn't move back to it. Tasks that ran in Claude Desktop remain on that computer after the upgrade.

*Why can't I upgrade a particular project?*
Most projects can be upgraded by their creator. Shared projects can't be, and neither can some projects with scheduled tasks or local folders. Organizations with custom data retention can't upgrade at launch, and no upgrade can be started in Claude Mobile. A project that can't be upgraded stays classic, and Claude gives you the reason.

*Will new projects be in our organization's data export?*
Not yet. Data exports don't currently include the new version of projects.